**Stopping teams from sending files as web links**

A logistics company has several teams calling Claude, and the platform lead wants them all to stop passing images and PDFs as links. So far the rule lives in a code review checklist that people forget.

The Claude Console has an organization-level switch for this. On the **Capabilities** page (https://platform.claude.com/settings/capabilities), an organization admin can turn off **Allow images and PDFs by URL**. It starts out enabled, and a change may need as long as an hour to take effect, so a test run right after flipping it can mislead.

The switch exists only on the Claude API, Claude Platform on AWS, and Claude Models on Google Cloud (Anthropic managed). Web search, web fetch, and the MCP connector each have their own setting on the same page, so the admin handles those individually.